**Q: After the tool result comes back, I'd expect the second request to Claude to be slimmer, with no tools and a lower token cap. Is that how Anthropic's support chatbot example does it?**

No. The Python chatbot in Anthropic's customer support agent guide sends the first request and the follow-up through the same method, `generate_message`, and both callers pass identical arguments:

```python
self.generate_message(
    messages=self.session_state.messages,
    max_tokens=2048,
)
```

Inside that method, the SDK call is always:

```python
response = self.anthropic.messages.create(
    model=MODEL,
    system=IDENTITY,
    max_tokens=max_tokens,
    messages=messages,
    tools=TOOLS,
)
```

The model (`claude-opus-5-6`), the system prompt, the tool list and the 2048-token limit therefore stay the same. What differs is the history: `session_state.messages` is sent in full each time, and by the follow-up it also holds Claude's tool request and the `tool_result` message.